**Where `readOnlyHint` and similar hints go in the Python Agent SDK**

Hints named `readOnlyHint`, `destructiveHint`, `openWorldHint` and `maxResultSizeChars` can be attached to a custom MCP tool built with the Python Agent SDK's `@tool` decorator. They belong to a type called `ToolAnnotations`. Supplying them is not required, and a tool without any simply has `None` in that slot. The slot is the `annotations` field on the tool's definition, the `SdkMcpTool` dataclass, typed `ToolAnnotations | None`.